Testing a voice-note app that turns spoken plans into calendar entries, a developer sends a transcript and a `create_calendar_event` tool to `claude-opus-5-6`. No confirmation sentence comes back, and he suspects a failure.

The Claude Messages API is telling him that it is his turn. When Claude determines a tool call is needed, the response has `stop_reason: "tool_use"`, meaning Claude is waiting for the tool's result. The content array then includes a `tool_use` block with the tool's `name`, a unique `id` and the structured `input`. With `response` returned by `client.messages.create` in the Anthropic Python SDK:

```python
if response.stop_reason == "tool_use":
    tool_use = next(block for block in response.content if block.type == "tool_use")
    print(tool_use.name, tool_use.id, tool_use.input)
```

The name says which function to run, the input supplies its arguments, and the id is what the returned result must reference.